A brief API overload can end a Claude async tool loop at a bad moment, when a slow tool call is still working in the background. Left at its default, the Anthropic SDK client tries a failed request again only 2 times. Allowing up to 10 retries lets the loop's Messages API requests outlast a short overload. In Python, the setting is passed when the client is created, through the `max_retries` argument: `anthropic.Anthropic(max_retries=10)`.